Partners of a wholesale coffee supplier are getting their own portal at `partners.example.com`. The main shop at `https://www.example.com` already has live login with Claude accounts, `example.com` is proven through its DNS record, and the portal needs its own return address after login.

Add that address as another redirect URI on the same Sign in with Claude OAuth app in the Claude Console. On a live app, a new redirect URI under the same proven domain as the homepage or a registered redirect URI starts no review.

Two things must be on a proven domain for the change: the new URI and the homepage. Both qualify here, since a proven domain covers its subdomains. Reusing the app also keeps accounts intact, because each app receives a different user identifier (`sub`) for the same person. Sign in with Claude is in beta.